**`type`, `key` and `hold_key` with a terminal in focus**

`type`, `key` and `hold_key` are keyboard tools in the beta computer toolset of the Claude Python and TypeScript SDKs. When a terminal, run dialog or launcher has keyboard focus, they run whatever Claude types, and a click is enough to start a program. Leave such applications off the desktop unless the task depends on one. Where it does, have a person approve keyboard input and clicks, and isolate the desktop so that commands reach only as far as the task requires.